**Timeline of one object in a customer-owned Google Cloud bucket**

Follow a single piece of Sealed Safety Data stored through Enterprise Frontier Safeguards (EFS), a beta feature, in your own Google Cloud bucket. Once its age passes 28 days it is deleted, and no sooner than a day after that it is removed for good. The bucket's own lifecycle rules perform both stages. When preparing the project, keep `constraints/storage.retentionPolicySeconds` from applying to it, and confirm that 0 is an allowed value under `constraints/storage.softDeletePolicySeconds`.